# Design note: parsing responses from Activate External Storage

Our admin tool calls the Claude API's beta method Activate External Storage to verify pending storage and make it available. External Storage is a bucket that the organization keeps in its own cloud account, and every Workspace it is attached to has its inference data written there by Anthropic. This note sets out how the tool reads what the method sends back.

**Success.** The body is a `BetaExternalStorage` object. Going by the example 200 response, the tool records `id`, `display_name`, `created_at`, `updated_at`, `setup_template_version` and `user_profile_id`, along with `type`, whose value is `"external_storage"`. The remaining two fields, `provider_config` and `status`, are objects:

```json
{
  "provider_config": {
    "account_id": "111122223333",
    "bucket_name": "acme-safety-retention",
    "region": "us-east-1",
    "type": "aws"
  },
  "status": {
    "type": "pending_configuration"
  }
}
```

Because three separate fields are called `type`, the tool labels them by full path: `type`, `provider_config.type` and `status.type`. The `provider_config` shown belongs to an AWS bucket and gives its `account_id`, `bucket_name` and `region`.

**Failure.** Method-specific error codes arrive as the value of `error.details.error_code`, so the tool reports that value next to the HTTP status. Six such codes use status 400. The other two have statuses of their own: `sandbox_egress_restricted` comes with HTTP 403, and `authorization_check_unavailable` comes with HTTP 503.

**Fallback.** Like any Claude API method, this one can also return the general HTTP errors. The tool keeps a default branch that shows the status and the raw body whenever none of the method-specific codes matches.